Responses from a Claude-powered kiosk at a botanical garden now arrive faster, thanks to a trimmed prompt. Yet the garden's director glances at the eval report, sees the slower version coloured as the winner, and asks why the team made things worse.

Latency is a lower-is-better metric, as are cost and error rate. In the claude-api skill's full eval viewer, such metrics must read that way on both the Summary chart and the colour scale. If either one implies that higher is better, the reader's first impression is backwards, which is what happened to the director. Checking this is part of verifying `report.html` before handing it over: the developer opens the report and confirms the direction for each of these metrics. Display problems in the viewer are corrected in `_state.json` or in the runner's `grade` output, and the report is then rebuilt.